Two directors have joined the board of a regional bakery chain, and the assistant secretary wants to know where her drafting assistant gets its knowledge of the board and of the company's writing style.

The board-minutes skill in Anthropic's corporate-legal plugin loads its context from the `## Board & Secretary` section of this file:

```
~/.claude/plugins/config/claude-for-legal/corporate-legal/CLAUDE.md
```

The skill reads four things there. The first is the minutes format, which is long-form narrative, action minutes or hybrid. The second is the minutes template extracted from seed documents, covering structure, resolution language and header format. The third is the board's composition and its committees. The fourth concerns written consents: what they are used for and any limits on them. The board composition in this file is also the skill's starting point for listing directors present.